**Q: The third-party eval CLI I'm using only takes `--model`. How do I get thinking and effort into the sweep?**

Usually the lightest approach is a small patch at the one place the harness calls the LLM, according to the eval-audit-and-sweep guide in anthropics/cwc-workshops. To find that spot, grep for `litellm`, `anthropic`, `client.messages` or `completion(`. Add a few lines there that read the thinking and effort values from environment variables and merge them into the call kwargs. Your sweep runner then sets those variables for each cell, meaning each model-and-settings combination. Confine the change to the agent-side call so that judge and user-simulator calls stay unaffected. The guide prefers environment variables to new CLI flags because they need no changes to the argparser.